`deny` is the answer to give a paused tool call when nobody is watching a Claude Managed Agents run (beta `managed-agents-2026-04-01`). Calls can pause for approval when the agent toolset uses the `auto` permission policy, set with `"default_config": {"permission_policy": {"type": "auto"}}`. The other answer is `allow`, and it should never be sent to every paused call.